Fatima, a DevOps engineer at a retailer, has been asked to bring the team's coding assistant under central control by Friday. She wants to know whether her account and the company's model provider qualify before she promises anything.

The tool is the Enterprise Admin Console, which can manage Claude Code in the terminal and in VS Code for Claude Desktop third-party (3P) organizations. Three organization-level conditions apply. The person doing the setup must be an Owner or Primary Owner of the organization. The **Connection** page under **Organization settings > Desktop 3P** must be saved, with a provider other than Claude Platform on AWS or Claude Models on Google Cloud (Anthropic managed). The developers must be members of the organization, like its Claude Desktop users.

If Fatima holds neither role, an Owner or the Primary Owner has to do the setup. Developers who aren't members yet need to join the organization first.